**Reading a three-level trace of a Claude call from C#**

A trace of a C# service that uses the Anthropic SDK can show three nested OpenTelemetry spans for one Claude API call. Reading from the outside in, the first belongs to the application, for example a span named `summarize_issues`. The second comes from the Anthropic C# SDK. The third comes from the Claude API. This shape appears when the SDK call runs inside the application's own span, and it is how API spans join that trace: your span contains the SDK span, which contains the API span.